For the SMS sessions of one particular user, the Zoom Phone API provides two endpoints under its SMS tag. If the sessions are wanted in descending order, the call is `GET /phone/users/{userId}/sms/sessions/sync`, which carries the operation ID `GetSmsSessions`. The plain retrieval of a user's sessions drops the `/sync` suffix: `GET /phone/users/{userId}/sms/sessions`, named `userSmsSession` in the Zoom plugin's Phone endpoint inventory.